**How to pick a template and generate a batch of designs with canva-creator**

The canva-creator skill, part of Anthropic's Small Business plugin in the anthropics/knowledge-work-plugins repository, has Claude produce Canva designs for a business owner's social posts. Its gotchas file gives these instructions for choosing a template and running a batch.

**First, let the owner choose the template.** According to the gotchas file, Canva Pro and Teams users have no brand-template API access. If Claude guesses a template by its name and guesses wrong, the designs arrive in the wrong colors and fonts, and the owner has to redo the work by hand in Canva. The file's example of this failure is eight designs in blue when the brand is green. For these users Claude should not auto-select. It lists the candidates from the owner's library and asks, as in the skill's sample:

```
I found 3 templates in your Canva library that could work for feed posts:
1. Square Post - Blue  (last edited March 2026)
2. Summer Promo - Green  (last edited April 2026)
3. Product Feature Card  (last edited Jan 2026)

Which one should I use?
```

**Then generate the batch in parallel.**

1. Fire all designs in the current batch at once.
2. Poll all the generation jobs concurrently.
3. Once every job is complete, export each design.
4. Verify the exported designs visually.
5. Present the designs to the owner only after that check.

The pattern to avoid is generating design 1, waiting, showing it, and then starting design 2. Repeated across 8 designs, the gotchas file says, this leaves the owner watching "a slow drip for 10 minutes."